**What `"autoPort": true` can and can't fix**

`"autoPort": true` in `.claude/launch.json` lets Claude pick a free port for a preview server in the Claude Desktop Code tab. It isn't a general cure for a server that stays stopped because its port is in use, `autoPort` is unset, its package manager script hardcodes the port, and `runtimeArgs` doesn't pass one. In that situation, the setting works only for a script that reads the `PORT` environment variable. The other fixes are to free the port, remove the hardcoded value, or change `port` to match the script.